**Complaints hidden on page two**

An owner who reads a report built from the first page of a review site may conclude that there are no new complaints when three sit on page two, since public review pages paginate, truncate and reorder. The remedy has two parts: label the scrape as partial, for instance "Yelp (web, partial)" with a note that only the most recent reviews are shown, and request an export from the owner a single time. Both instructions to Claude come from review-reputation, a skill in Anthropic's Small Business plugin, which puts the export at two minutes and says it fixes every run afterward.